Check, then renew: those are the two actions for an organization that supplies its own server certificate to a Claude Enterprise MCP tunnel when the certificate misses a requirement. The replacement has to be one that passes. A certificate that falls short is one of four causes for which Anthropic rejects the proxy's certificate, and the symptom in the proxy's log is `tls handshake failed` recurring with every request.